Data export is the step to take before deleting a Claude account if you want to keep what you've saved. The export is done on web or desktop. Timing matters because account deletion is permanent: afterward you no longer have access to conversations, projects or other saved data, and the account can't be restored.